Having the SDK check each `navigate` call against a URL policy, or ask an approval callback before a desktop action runs, requires the browser or computer toolset class from the Python or TypeScript SDK. That choice also fixes the API: these beta classes work through the Messages API. A project that was going to be built on Managed Agents cannot use them, because Managed Agents does not offer the browser and computer use SDK toolsets.